**Dropping particular tool results versus condensing everything**

A developer whose agent already uses Claude's memory tool for persistent files may want one of two behaviors as the conversation grows. If the goal is to clear specific tool results, handled on the client, the matching feature is context editing. If the goal is an automatic summary of the entire conversation, produced on the server once the context window limit draws near, the matching feature is compaction. Both are supported companions to the memory tool for managing long-running conversations.